A platform team keeps a dozen small plugins in subfolders next to their catalog file and likes it that way: one place to review, one place to edit. They don't want to rewrite every entry, but installs break for colleagues who added the catalog through a link to the JSON file.

Relative `source` paths such as `./plugins/my-plugin` do work in a Claude Code marketplace when the marketplace is added from git. The team should host the marketplace in a git repository and tell users to add it with the repository URL, not the URL of `marketplace.json`. For a git source, Claude Code clones the whole repository, so the plugin folders come along and the relative paths resolve. With a plain file URL, Claude Code downloads only `marketplace.json`, which is why the earlier installs failed.